A curriculum director for a group of schools is reviewing a geography unit. Judging it against general principles is not enough for him; he wants the review tied to the curriculum content that Oak currently holds.

The Oak National Academy plugin for Claude includes `oak-curriculum-principles-mcp-enabled` for this purpose. It grounds Oak's six curriculum principles in Oak's live curriculum data, and it does so by using the Oak Curriculum MCP server. The six principles are knowledge and vocabulary rich, sequenced and coherent, evidence-informed, flexible, diverse, and accessible.

The plugin also has a separate item, `oak-curriculum-principles`, that applies the same principles. The one described as grounding them in live data is the MCP-enabled item. It is meant for creating or reviewing a curriculum, unit, lesson or resource, so his unit review falls within its stated use.